Resolution, in an eval that compares Claude API prompts, models or configurations, is the ability to see an effect of the size you are looking for. It is separate from correctness: task design, harness, metrics and grader can all be sound while resolution is too low to support the decision. Check it at two points, once before the first full pass over the cases and again before round 1 of a hillclimb (repeated rounds of changing the system and rescoring it). Learning of the shortfall after several paid rounds is the costly route.